Dana runs a small wholesale business and has built dozens of inbox filters that match words in the subject line. They fail whenever a supplier phrases a message differently, and her developer wants rules that can ask for a judgment when plain matching is not enough.

The email-agent demo in the anthropics/claude-agent-sdk-demos repository, a Claude Agent SDK demo, shows a design for this. Its listeners are TypeScript files that respond to email events. A listener can spawn a Claude subagent on demand by calling `context.callAgent()`, passing a prompt and a schema for the answer. The listener then uses the structured output to decide what to do with the message.

One caution for Dana's developer: the demo's Finance Email Labeler example marks its `callAgent()` option as applying "when callAgent is implemented", and marks keyword heuristics as the current implementation.